**What do I put in the body when asking the Claude API for an action link?**

Hi all, I'm fairly new to this. I found the route for creating a link for a user profile's end customer, but I can't work out how the API knows what the link is supposed to do once somebody clicks it.

**Answer:** You tell it through the `action` body parameter. In the Claude API's Create Action URL endpoint (`POST /v1/user_profiles/{user_profile_id}/action_urls`), `action` has the type `UserProfileAction` and specifies the action taken by the person who opens the URL. It is an object with a `type` field:

```json
{
  "action": {
    "type": "enroll_end_user"
  }
}
```

With that value, the end-user whom the profile represents enrolls in a program.